**Q: My schema for `claude -p --json-schema` has `"format": "email"` on a field, and Claude Code accepted it. So the value is guaranteed to be a valid email address, right?**

Acceptance isn't enforcement here. Claude Code allows schemas that use the JSON Schema `format` keyword, but it treats `format` as an annotation and doesn't enforce it. Take this run:

```bash
claude -p "Extract the maintainer's email from package.json" \
  --output-format json \
  --json-schema '{"type":"object","properties":{"email":{"type":"string","format":"email"}},"required":["email"]}'
```

The schema causes no error, yet Claude Code doesn't check that the `email` value in the response's `structured_output` field matches the email format. If your script depends on a well-formed address, validate the string in your own code after reading it.